The "Export logs" button in a Claude Enterprise organization sits in Organization settings > Data and Privacy. Organization Owners and Primary Owners can click it to start an audit log export, which aggregates all of the organization's audit logs from the past 180 days. Organizations that use customer-managed encryption keys can't export with this button. An organization that runs Claude Desktop on a third-party provider (3P) and manages it from the Enterprise Admin Console finds the button on a different page, because it has no Data and Privacy page.